The Claude Fable and Claude Mythos models at versions 5, 5.1 and 5.2 begin caching a prompt prefix at 512 tokens, the smallest minimum in Claude prompt caching. Claude Opus 5, Claude Opus 5.5, Claude Opus 5.6, Claude Sonnet 5.5, Claude Sonnet 5.6 and Claude Haiku 5.5 belong to the same tier. A prefix below the minimum silently isn't cached, even with a `cache_control` marker. Check the prompt caching docs before relying on the values for these models.